**Q: What do the red, yellow and purple dots on Claude's PR comments mean?**

They mark severity. Code Review for Claude Code, the GitHub pull request reviewer on Team and Enterprise plans (not available with zero data retention enabled), tags each finding with one of three levels:

- 🔴 **Normal**: a bug that should be fixed before merging.
- 🟡 **Nit**: a minor issue that is worth fixing but isn't blocking.
- 🟣 **Pre-existing**: a bug that already exists in the codebase and wasn't introduced by this PR.

Despite its name, Normal is the level to address before you merge. A purple marker tells you that your change didn't cause the bug.